# Decision Guide: Tighten or Loosen Single-Cell QC Thresholds?

The scverse QC guidelines in the single-cell-rna-qc skill of Anthropic's bio-research plugin flag outlier cells with the median absolute deviation (MAD). Bounds are set at the median plus or minus a chosen number of MADs, so a lower number filters more strictly and a higher number keeps more cells. The questions below follow the cases in which the guidelines suggest considering a change.

**Is there evidence of poor quality? Consider lower MADs if:**
- High ambient RNA contamination is suspected.
- The QC visualizations show many low-quality cells.
- Downstream analysis shows clustering driven by quality.

**Would strict bounds discard valid cells? Consider higher MADs if:**
- The study targets rare cell populations.
- The dataset is of high technical quality.
- The cell types naturally have extreme values, as neurons do with their high mitochondrial percentage (MT%, the share of counts from mitochondrial genes).

**Which tissue is it?** The default hard threshold is 8% MT content, and the guidelines adjust by tissue.

| Tissue | Suggested adjustment |
|---|---|
| Brain or neurons | May need a higher MT% threshold, 10-15% |
| Blood | Can be more stringent, 5-8% MT% |
| Tumor samples | Often need more permissive thresholds because of biological variation |

**Is background RNA high in droplet-based data?** Lowering MADs is one response, and the guidelines describe a separate one: ambient RNA correction, which removes contamination that comes from lysed cells. They recommend it when droplet-based data carries high background RNA and name SoupX, CellBender and DecontX as tools. This correction lies outside the skill's own workflow.